**Q: What fields are in the Synopsis of the protocol template that Anthropic's clinical-trial-protocol skill uses?**

The Synopsis is Section 1.1 of the NIH/FDA clinical trial protocol template, and it takes the form of a table with ten fields. From top to bottom they are Title, Study Description, Objectives, Endpoints, Study Population, Phase, Description of Sites/Facilities Enrolling Participants, Description of Study Intervention, Study Duration and Participant Duration. The Objectives and Endpoints fields each have placeholders for primary and secondary entries. The Synopsis is the first subheading of Section 1, Protocol Summary, where no text is entered directly under the main heading. Section 1.2 Schema and Section 1.3 Schedule of Activities follow it.